**Q: What goes into the runbook skill that Anthropic's analytics agents use?**

The runbook skill encodes the process a senior analyst would follow, as Anthropic's data team described in its June 2026 article on self-service analytics with Claude. A skill in Claude Code is a folder of markdown the agent reads on demand. The runbook has the agent clarify the question, find sources through its paired knowledge skill (a thin router to the semantic layer and domain reference files), run the query, and then loop the result through adversarial review sub-agents. It also bundles a dozen reusable analysis patterns, including retention curves, rate decomposition and funnel analysis, so that common requests don't get reinvented each time.